**I'm building a model picker and want to tag every model that has preserved thinking. What goes on the list?**

Nine models get the tag for preserved thinking, the feature that determines which thinking blocks from earlier turns Claude can use:

- **Fable:** Claude Fable 5.2 and Claude Fable 5.1
- **Mythos:** Claude Mythos 5.2 and Claude Mythos 5.1
- **Opus:** Claude Opus 5.6 and Claude Opus 5.5
- **Sonnet:** Claude Sonnet 5.6 and Claude Sonnet 5.5
- **Haiku:** Claude Haiku 5.5

Make the tag depend on the platform, because some cloud platforms list only part of this set. Claude Platform on AWS, for example, lists seven of the nine.